Amara builds websites for small restaurants. When VS Code shows her `The connection to Claude Code ended`, her habit is to open a new chat and paste in a summary of everything discussed so far.

That workaround isn't needed with the Claude Code VS Code extension. The notice means that the connection to the `claude` process ended without an error before her message was acknowledged or finished. She simply sends the message again: the next message starts a fresh `claude` process, and that process resumes the conversation.

If the notice repeats, something may be ending the process each time. Amara then opens a terminal in the same project and runs:

```bash
claude
```

A failure that keeps ending the process usually reproduces there with its real error message, which gives her something specific to fix.